A `gateway.replicaCount` of `1` is the right setting for a second Helm install that sits beside one default install during a certificate option change on a Claude Enterprise MCP tunnel. The default install has two tunnel clients, and all installs together may have at most three (pods and hosts). That leaves room for one more, and going over the limit means that a client can be refused.